A web developer building a biology study tool with Claude finds that the body illustration shows up but no organ responds to hover or click. He is using the SVGs from the npm package `@ebi-gene-expression-group/anatomogram`, and they were optimized during the build.

Those SVGs carry embedded UBERON ontology IDs, and the app relies on them to target individual elements. Optimization strips those IDs unless told otherwise, leaving the code with nothing to select. His prompt to Claude should therefore say to set `cleanupIds: false` when optimizing:

```
Set cleanupIds: false when optimizing
(the UBERON IDs are how you target elements).
```

Putting this line in the first prompt keeps the IDs intact from the start, so Claude can tie each structure to its interactions.